**Spend limits in the Claude Enterprise Admin API**

A spend limit caps how much a member of a Claude Enterprise organization can spend. Claude Enterprise admins can manage these member limits through the Claude Enterprise Admin API. The spend limit features first ran in public beta and are now generally available.

The features fall into two groups: reading and changing.

*Reading.* For each member, an admin can retrieve three things:

- the effective limit, meaning the limit that actually applies to that member;
- where that limit comes from;
- the member's spend so far this month.

*Changing.* An admin can set a per-user override, which is a limit assigned to one specific member, and can clear that override later. When a member asks for a higher limit, the admin can approve or deny the increase request.

The two groups serve the same decisions. Before changing a member's limit, an admin can look at what the limit currently is, what it derives from, and how much the member has spent this month. Because approvals and denials are available through the Admin API, admins can connect their own approval tools to this process.